**Q: Once our design system is in Bolt, do we have to maintain it there from then on?**

You don't. StackBlitz was deliberate about not making Bolt the source of truth for a company's design system. After Bolt's design system agent, built on the Claude Agent SDK, finishes its run, the result lives inside Bolt as a browsable library with all of the company's components, sections and pages in one place. Your team keeps making changes on its own end. When the design system has been updated, you come back to Bolt and reindex, and the agent performs an incremental update.